A language tutor opens a vocabulary quiz that he made in a Claude chat and wants to pass it to a student. A friend told him to click "Share," but no button with that name appears. He sees "Publish."

His quiz is a legacy artifact, a kind made in a chat. Legacy Claude artifacts show "Publish" or "Share & copy link" instead of "Share," so he uses the button that his artifact displays and not the steps of the "Share" menu.

A second kind of artifact also differs. Live artifacts are Claude Cowork artifacts made before August 19, 2026, and they have their own sharing rules. If the tutor had made something in Cowork before that date, the live artifact rules would apply to it.